A Claude user who wants an independent guide to LinkedIn Sales Navigator can find one in the Claude marketplace at claude.com/marketplace/plugins/guide-for-sales-navigator. LinkedIn has no affiliation with this plugin, according to its listing, which credits Khalid Saidi as the author and says the content comes from paraphrased notes on Sales Navigator's help articles. The plugin is called Sales Navigator Guide by Khalid Saidi.